A university lab's device administrator wants leaner activity logs from Claude tasks on shared workstations. After her rollout, most machines send only metadata, but a few that missed updates still send prompt text.

She deployed this value for the `otlpContentCapture` key, the per-device setting for content in Cowork's OpenTelemetry events (Team and Enterprise plans):

```
[]
```

With that empty list, Cowork sessions that run on the device carry no content once Claude Desktop restarts. The value must be those two characters, because an empty string is read as if the key weren't set.

The outdated machines are the likely cause. Claude Desktop versions before 1.15962.0 ignore both this key and the organization's **Content capture** checkboxes, and they can send content. Version 1.26832.0 or later follows both settings, so she should update every workstation to at least that version.